Polling a session over and over to see whether its state has changed is avoidable in the Claude Managed Agents beta. Register an endpoint in the Console and state changes are pushed to it instead. Expect each delivery to be small: treat it as a signal, verify it using HMAC, and afterwards fetch the information you need. This push mechanism, with its thin payload and follow-up fetch, is the webhooks feature.